**Q: I heard that an Apple device management company rolled out Claude to its whole staff. Who was it, and did employees actually use it?**

A: That was Jamf, a large software company based in North America that manages and secures Apple devices for more than 70,000 customers worldwide. When Jamf set out to bring AI to its entire workforce, it chose Claude Enterprise as a tool any employee could pick up on day one, and it procured the product through AWS Marketplace. According to Anthropic's case study, active usage reached 89% among licensed employees within eight weeks of the company-wide launch. The 89% figure is a share of employees who held a license.